**Q: A colleague at another company picks Claude Fable 5 in Claude Desktop. We're on a third-party deployment. When did that model show up, and should everyone have it?**

Claude Fable 5 was added to the model picker in Claude Desktop v1.17377.2, released on 2026-07-01, as a change for third-party (3P) deployments. It was not added for everyone: the release put Claude Fable 5 in the picker for organizations with access. If you don't see it, check whether your app is at v1.17377.2 or later and whether your organization has access to the model. That addition was the only user-facing change reported for v1.17377.2.